**`asUser()`, `asAssistant()`, and `asSystem()` in the Claude API Java SDK v3**

`asUser()`, `asAssistant()`, and `asSystem()` return the role-specific class held by a `MessageParam` union in Java SDK v3 (API version `2026-10-21`). That class is where `_role()`, `_content()`, and `_additionalProperties()` are now found. The union still answers `role()` as it did in v2. Its `content()` returns a `MessageContentParam`. In beta the return type is `Optional<BetaMessageContentParam>`, since a beta system message is allowed to have no content.